**How to show Claude the elapsed time in an agent loop**

Two prompt changes on the Claude API aim to shorten the typical task as well as the slowest ones: telling the model that time matters, and showing it how much time has gone by. The steps below add them without losing the prompt cache.

1. Review Anthropic's migration guidance for your target model first. Some models read harness text inside or straight after a tool result as a possible prompt injection.
2. State the elapsed time together with any limit, for example 40 seconds used out of 120.
3. Put the clock after the newest user message. Never edit earlier content to insert or refresh it, because the cached prefix has to keep matching.
4. Prefer sending the clock as a new message. Where the model accepts a mid-conversation system message, use that.
5. Otherwise use the in-message form, in which the clock goes at the end of the newest user message. Every clock from an earlier turn stays exactly as it was sent.
6. If the loop also caps calls per task, it should send a last-call message, which warns the model that its next call is the final one. Place it as you place the clock: as a new message or, in the in-message form, at the end of each of that turn's tool results.

Anthropic has measured the effect of these two prompt changes, but its figures belong to the placement it tested. If yours differs, the numbers do not carry over, and you need to time the change on your own workload.